Internal tickets at a company with a guitar-practice assistant have a checkbox labeled "Anthropic got our answer." A developer wants to tick it automatically and plans to do so whenever the matching investigation request is marked as finished.

A more precise field exists. These requests are Safety Cases, part of Enterprise Frontier Safeguards, which is in beta. After Anthropic reads a valid response file, it rewrites the Safety Case file under `review-cases/` with `status.type` set to `closed`. The confirmation of receipt is in `status.reason`: when `status.reason.type` is `responded`, Anthropic has received the team's response.

So the automation ticks the box on `responded`. It must also handle a `status.reason` of `null`, which can occur even when Anthropic has the response. For those tickets, on Claude Platform, it reads the Safety Case through the Safety Cases API, which always gives a reason.